**Q: Where in the Claude Console do I see our tier, our limits and our monthly cap?**

Two Claude Console pages cover this for the Claude API:

- **Rate limits** (`platform.claude.com/spending/rate-limits`) shows your organization's usage tier and its current limits.
- **Spend limits** (`platform.claude.com/spending/spend-limits`) shows your organization's monthly spend cap, which is the most it can spend on the API in a calendar month. You also set your own spend limit there.

One caveat applies to the tier label. On Claude Platform on AWS and on Claude Models on Google Cloud (Anthropic managed), the Rate limits page displays **Custom tier** for every organization, regardless of its real usage tier.